A one-line-per-member summary of spend versus monthly cap needs three values from each row: `scope.user_id`, `period_to_date_spend` and `amount`. Test `scope.type == "user"` before reading the user ID, and substitute "unlimited" for a null amount. With a Claude Enterprise organization's Enterprise Admin API key stored in `ANTHROPIC_API_KEY`, the rows come from the Python SDK's beta Spend Limits API method, `spend_limits.effective.list`:

```python
import anthropic

client = anthropic.Anthropic()

for row in client.beta.organization.spend_limits.effective.list(limit=20):
    if row.scope.type == "user":
        cap = row.amount or "unlimited"
        print(row.scope.user_id, row.period_to_date_spend, cap)
```